On his first week at a game studio, a build engineer is asked to add a new token issuer to the studio's Claude API organization and then confirm that it shows up alongside the others. Both steps use the same Federation Issuers path, and only the HTTP method changes.

To create a federation issuer, he sends a `POST`:

```
POST /v1/organizations/federation_issuers
```

To list federation issuers afterward, he sends a `GET`:

```
GET /v1/organizations/federation_issuers
```

Neither path includes an issuer ID. Both calls require an OAuth access token with the `org:admin` scope, which he can get from `ant auth login --scope org:admin` or from a workload identity federation rule. An Admin API key is not accepted for either the create call or the list call.